Passwords, one-time codes, and key passphrases can be requested by Claude Desktop during an SSH sign-in through a named, non-Microsoft OpenSSH client on Windows only when two things hold. A working `ssh-keygen.exe` must sit next to the client. The SSH configuration must also contain no `Match exec` line and assign the host none of these: a jump host, `ProxyCommand`, `KnownHostsCommand`, `PKCS11Provider`, or `SecurityKeyProvider`. A connection whose configuration meets that second requirement is called a direct connection.